**I stick to Command Prompt rather than PowerShell. What's the CMD way to check that Claude Code's native install is on my machine?**

Use `dir` on the path where the Claude Code native installer puts the executable on Windows:

```batch
dir "%USERPROFILE%\.local\bin\claude.exe"
```

A listing for `claude.exe` means the program is there, and the next thing to check is whether its folder is in PATH, the directories your shell searches for programs.

Either `File Not Found` or `The system cannot find the path specified.` means there is no native install. Install Claude Code in that case, unless you installed it another way, such as with npm or WinGet. With one of those installs, check for conflicting installations instead.